**Sizing the work to take a Claude Opus 4.6 agent to Claude Opus 5.6. What request-level changes am I looking at?**

Group them three ways.

Removals: take out sampling parameters and the `disabled` thinking type.

Replacements: swap thinking budgets for an effort level that you set explicitly, change forced tool use to `auto`, and move computer use to the toolset. That last change also requires updating your agent loop.

Checks: review requests that ask for fast mode, hold each batch request to 128,000 output tokens, and, if you use the advisor tool, point it at a supported advisor and expect encrypted advice.

Don't skip the removals. Thinking is always on in Claude Opus 5.6, and the model rejects thinking budgets and sampling parameters.